**I'd like to include a spreadsheet with every request, just in case Claude wants to run code on it. No call, no charge, right?**

That assumption fails once files are involved. If a Claude API request with the code execution tool includes files, those files are preloaded onto the container, and execution time is billed even when the tool is never called.

This matters when code execution is billed by time, meaning the request includes neither `web_search_20260209` (or later) nor `web_fetch_20260209` (or later). In that mode execution time has a 5-minute minimum, each organization gets 1,550 free hours per month, and further usage costs $0.05 USD per hour, per container. To conserve hours, include the spreadsheet only in requests likely to need it.